**`platform: aks` in `cma-values.yaml`**

With `platform: aks`, self-hosted Claude Managed Agents targets Azure Kubernetes Service. Sandboxes run on a node pool with Pod Sandboxing, labeled `cma.anthropic.com/sandbox-node=true` and tainted `cma.anthropic.com/sandbox-node=true:NoSchedule`. A second value, `aks.networkPolicy`, names the cluster's network policy engine, which is `cilium`, `calico`, or `azure`:

```yaml
platform: aks
aks:
  networkPolicy: cilium
```

NetworkPolicy must be enforced, and the upstream Agent Sandbox controller must be present with its extensions. Test the chart on your own cluster before agents do real work there.